**Q: So the support side can be the one to kick off a Zoom Cobrowse session, not only the customer?**

Correct, in one of the three illustrative scenarios from the customer support co-browsing guide in the partner-built Zoom plugin (`anthropics/knowledge-work-plugins`). For onboarding new users, an onboarding specialist starts the cobrowse session and the customer joins via PIN, then follows a guided tour in their own browser.

The other two scenarios begin with the customer. Complex form assistance covers a case such as a multi-step insurance application, where the customer clicks for help. Technical troubleshooting covers a customer who can't find account settings and starts cobrowse from help chat; the agent uses the pointer to show the navigation path, and no screen sharing software is needed.